**I grepped the dispatcher log for deleted sessions with leftover volumes, and mine isn't there. Does that mean it's cleaned up?**

Not necessarily. In self-hosted Claude Managed Agents on Kubernetes, the dispatcher writes those lines every 5 minutes, so wait 5 minutes and run the search again:

```bash
kubectl -n cma logs deployment/cma-dispatcher --since=6m \
  | grep "could not check the claim's session" | grep "403 Forbidden"
```

Each line is a session that appears deleted and still has a volume, with its ID after `session_id`. If yours is still missing after the retry, query the cluster directly:

```bash
kubectl -n cma get sandboxes -l anthropic.com/session-id=<session-id>
```

An empty result means the volume is gone. Outside GKE, use `sandboxclaims` in place of `sandboxes`.